**How to plan an Inference hooks setup for Claude Enterprise**

Inference hooks let a Claude Enterprise organization approve or reject governed requests, the inference requests behind a user's conversation or session. The person configuring them needs the `organization:manage` permission in claude.ai, held only by the Owner and Primary owner roles. Configuration covers these tasks:

1. **Allow Inference hooks for the organization.**
2. **Set up and test the AI security server.** This is the HTTPS service, operated by your organization or its security vendor, that returns verdicts. Calls flow from Anthropic to this server. That is the opposite of the Compliance API, where your organization places calls to Anthropic's API.
3. **Choose what to check.** **Check prompts and tool calls** is on by default and is required for both the `prompt` and `tool_call` events. The `tool_call` event also needs **Validate tool calls**. The `file` event needs **Check files**.
4. **Choose how failures are handled.**
5. **Enforce verdicts.**

While deciding what to check, consider file checks. They are a beta feature that examines files members upload on claude.ai. A `file` event fires for a covered file before the file is stored. The server can see the file's details, and it can see the whole file if an Owner turns on **Send file content**. Coverage is partial, since file checks do not apply to every upload.

With verdicts enforced, each governed request and each covered file is allowed or denied in real time. For a denied prompt, the user sees a blocked-by-policy message built from the verdict's `deny_reason` field followed by a standing message that administrators configure.